An administrator who looks after Claude Code for a few hundred engineers has found that some of them launch it with every approval step switched off on their regular workstations. So far her only control is a wiki page asking people not to.

Claude Code has a setting that enforces this. The mode in question is `bypassPermissions`, started with `claude --permission-mode bypassPermissions` or the equivalent `--dangerously-skip-permissions` flag. Most tool calls run unreviewed in it, so prompt injection or unintended actions can go unchecked. Administrators can block the mode by setting `permissions.disableBypassPermissionsMode` to `"disable"` in managed settings. The value is the string `"disable"`.

For engineers who mainly wanted fewer interruptions, she can point to auto mode, which provides background safety checks with far fewer permission prompts.